**Three Reduced Setups Compared: data-consolidate in Claude for Manufacturing**

The data-consolidate skill in the Claude for Manufacturing plugin builds one workbook, with a tab per entity, from export files and live connectors. It defines how a run proceeds when some of those inputs are absent. The freshness banner mentioned below is the part of the data quality report that shows how current each source is.

| Setup | What the run uses | How the skill rates it | What Claude is told to state |
|---|---|---|---|
| No live CMMS (maintenance system) connector, such as Limble | Assets and maintenance work orders from the scheduled export | The default, and minor, since the CMMS is one of roughly ten inputs | In the banner, that maintenance data has the export's freshness |
| No connector at all | The export folder alone | A complete outcome | Which sources were file-sourced |
| No files at all | The ERP and any live CMMS connector | Also a complete outcome | That every source was connector-sourced |

In the first setup the label keeps exported maintenance history from being read as the current morning's tickets.

The third setup needs a date window, which Claude asks for or takes from the plant context, and the connector pulls are scoped to it. Seven tabs can be filled: parts, production work orders, sales orders, inventory, assets, purchase orders and maintenance work orders. The banner shows connector timestamps in place of an export cadence.

Five tabs cannot be built without files: production output, downtime, inspection, plan and lots. Lots are on that list because lot numbers come only from the MES (manufacturing execution system) or quality exports. Each of the five is named as missing, because an absent tab is a named gap, whereas an empty one reads as "nothing happened."